# How to export Claude Desktop telemetry to your own collector in Claude for Government

Administrators of Claude for Government can send Claude Desktop activity to an OpenTelemetry collector that the agency operates. OpenTelemetry is the format of the export, and the collector is the service that receives it.

1. **Set the destination.** Open the Config page and fill in **Telemetry endpoint** with your collector's address. The export delivers data to that endpoint and to no other.
2. **Know what arrives.** The export carries tool-call metadata: tool name, connector, outcome, duration, and approval status.
3. **Decide on content.** Prompt, response, and tool content join the export only for the categories you pick under **Telemetry content capture**, also on the Config page. No category is selected by default. Whatever you select goes from Claude Desktop to your collector and never to Anthropic.
4. **Plan for review after the fact.** The export lets you examine tool calls once they have happened. Claude for Government has no inline content-inspection or data loss prevention (DLP) gate. Besides the export, the other inspection point is your own network proxy, which sees the traffic routed through it.

Step 3 changes where copies of conversations exist. Conversation content stays on the user's device, and any captured categories are additionally sent to your collector. Model requests take a separate path: the Claude for Government service proxies them to the model endpoint inside the FedRAMP High boundary and records per-request metadata only, without content.